**`read:compliance_org_data` and `read:compliance_user_data`**

`read:compliance_org_data` is the scope that a Compliance Access Key needs for the Claude Compliance API directory endpoints (organizations, roles, groups) and the effective-settings endpoint. `read:compliance_user_data` replaces it on three of them: the user endpoint, the user-preference endpoint (in beta, for Claude Enterprise organizations only), and the group-member endpoint. A key intended for directory enumeration should be created with both scopes. Without `read:compliance_user_data`, listing an organization's users returns 403 Forbidden.